A weather forecasting company has two workspaces on Claude Platform on AWS. One points at a bucket in the company's own cloud account, and the other was left on Anthropic-managed storage. An engineer drawing the system diagram assumes that prompts and responses are handled identically in both.

They differ under Enterprise Frontier Safeguards (EFS), which launched in beta on November 23, 2026 on Claude Platform, Claude Platform on AWS, and Claude Models on Google Cloud (Anthropic managed). EFS is Zero Data Retention (ZDR) for eligible organizations that use Claude's most capable models. Anthropic doesn't retain the prompts and responses. Encrypted copies of them, called Sealed Safety Data, go to a bucket in the customer's own cloud account.

A workspace on Anthropic-managed storage isn't on EFS, because Anthropic stores that workspace's Sealed Safety Data. The diagram should show the second workspace outside EFS.